**Settings that work under both Claude thinking types**

A codebase that sends some Claude API requests with adaptive thinking and others with the deprecated extended thinking may want one tool setting that is accepted either way. Forcing a call doesn't qualify: under extended thinking, a request with `any` or `tool` comes back as a 400 error. Two values avoid the conflict and work with both thinking types. They are `auto` and `none`, set in the `tool_choice` parameter.